Producing a complete clinical trial protocol for a medical device or drug takes six steps, numbered 0 through 5 and run one after another. Where the run begins depends on saved progress files called waypoints: with none present it opens at Step 0, and with waypoints on hand it picks up from the last step that was completed. The clinical-trial-protocol-skill, in the anthropics/life-sciences GitHub repository, calls this Full Protocol Mode.